A data engineer named Tomás, working at a regional newspaper, sends a Claude API request involving a credential and an analytics vendor's server. The request is refused, and he suspects that a setting inside his own organization is in the way.

He is right if the response is HTTP 400 with the error code `credential_host_restricted`. According to the Claude API beta reference, this code means the organization has a network rule covering a host in the request. The rule may do either of two things: block requests to that host, or require approval for them. Both cases return the same code.

This differs from `credential_host_not_allowed`, also a 400, which applies to a host that no credential may reach. For Tomás's error, the `details` field holds a `BetaCredentialHostRestrictedErrorDetails` object with `error_code: "credential_host_restricted"`.